A network device that strips headers or query parameters has no place on the path to the Anthropic API. Check for one whether traffic goes directly or by way of a corporate egress proxy, because both routes are covered. The path to check begins at the self-hosted Agent Proxy, the public beta Claude Code component that carries Anthropic API calls for self-hosted runners.